Anyone adding a Zoom Probe SDK check ahead of a join or start flow has three warnings to keep in mind. Incomplete cleanup can leave residual device or network usage behind, browser support does not stay fixed over time, and the renderer and report schema can drift across versions. The partner-built Zoom plugin for Claude lists these as the risks of its "Probe SDK Preflight Readiness Gate" use case.